**Tab-management results**

`new_tab`, `switch_tab`, `close_tab` and `list_tabs` are the tab-management members of the Claude API's browser use tool (`browser_toolset_20260801`). A successful result for any of them consists of exactly one `browser_state` block, with neither text nor an image beside it. All other members are more flexible: they return text or an image and may add a `browser_state` block. This result content is one of two points where browser batches differ from the computer use tool's batch contract; the other is the halt text sent for calls skipped after a failure.